**`[REDACTED]` in Claude Code's output for a plugin MCP server**

Output such as `Command: stdio` with `DB_URL=[REDACTED]`, or `URL: ws` with headers shown as `<name>: [REDACTED]`, is deliberate. Values set for a plugin's stdio or WebSocket Model Context Protocol (MCP) server can hold credentials, so Claude Code hides them. To inspect the actual settings, find the plugin on disk and open its `plugin.json` or `.mcp.json`. The command that redacts this way is `claude mcp get`; its companion `claude mcp list` likewise displays `ws` instead of a plugin WebSocket server's URL.